# Troubleshooting: a Claude API service account update is rejected

This entry covers failed calls to the Update Service Account endpoint of the Claude API, which edits a service account (a named non-human identity within an organization). Four checks relate specifically to this endpoint.

**The request carries an Admin API key.** This endpoint does not accept Admin API keys. It needs an OAuth access token that has the `org:admin` scope. Such a token comes from `ant auth login --scope org:admin` or from a workload identity federation rule. Check both the kind of credential and its scope.

**The response status is 400.** Check whether the service account has been archived. An archived service account cannot be updated, and an attempt to do so returns HTTP status 400.

**The token has the `org:admin` scope, and the body sets the role to admin.** Look for this in the request:

```json
{"organization_role": "admin"}
```

Setting `organization_role` to `admin` may require an interactive credential, which is a user OAuth token or a Console session. The condition holds even when the account already has the `admin` role, so a script that resends the existing value is subject to it too. If no role change is intended, remove the parameter. If the change is intended, use an interactive credential.

**The response status is 403.** Read the value of `error.details.error_code` in the response body. The endpoint can return the code `sandbox_egress_restricted` with HTTP status 403.

When none of these checks matches, the failure may be one of the general HTTP errors, which any Claude API method can also return.